A consultant who advises businesses outside retail reads about Triple Whale and asks two things: whether the company intends to serve other sectors, and how far its systems run on Claude. At the time of Anthropic's case study, Triple Whale was optimized initially for ecommerce and retail and planned to expand to broader industries while deepening its Claude integration. It was actively transitioning from GPT-4 to Claude 3.7 across its systems, including the main MOI chat, which handles thousands of daily analytics questions. Anthony DelPizzo, Director of Product Marketing, said: "Our long-term vision is to expand beyond ecommerce and retail, powering more efficient growth for businesses in any vertical." The expansion was stated as a plan, and the model migration was still in progress.